`web_fetch` in Claude Managed Agents (beta) opens only URLs that have appeared in the session through an accepted source, and the way a link is written affects whether it works. The scheme is not required: `example.com/docs` can count even without `https://` in front. A link that displays words in place of its address, such as "Contact support," is less dependable, because `web_fetch` cannot always open it. Sending the URL itself in a user message supplies an address that has not yet appeared.